While testing a research notebook in which Claude runs analysis scripts, a bioinformatics developer executes every requested command on his laptop under his own account. One command never finishes and freezes the app, and he has no record of what ran before it.

Commands that arrive through the Claude API's bash tool (`bash_20250124`) are untrusted model output, and the tool is client-executed, so protection is the job of his code. Four measures apply to this situation. Commands run in an isolated environment: a container, a VM or a restricted user. Timeouts are set, which would have stopped the hung script. Resource limits are set as well. Every command is logged, which gives him the missing history.

The handler also applies an allowlist of permitted executables and rejects shell operators such as `&&` and `|`.